**Dreaming writes elsewhere**

A dreaming session is a way to condense a Claude Managed Agents memory store (beta), and it never modifies the store it consolidates. Fragmented content is merged into a separate, newly created output store, which leaves the original holding as many memories as before. Two tasks remain for the developer: point sessions at the output store, then retire the original by archiving it (one-way, read-only) or deleting it (permanent).